**Q: I've used AI for a couple of semesters and worked out my habits early on. Do I need to keep revisiting them, and how would I even check myself?**

Yes. The AI Fluency for Students course on Claude Academy stresses that continuous reflection on your AI practice is crucial. Regular reflection is how you keep growing and keep your AI use aligned with your values, so settling your habits once is not enough. The course suggests asking yourself questions such as:

- "Is this helping me grow?"
- "Am I developing needed skills?"
- "Am I being honest about AI's role?"

These questions appear in Lesson 5, "Being the human in the loop," which is about remaining the decision-maker in your AI interactions.